A school-bus routing company runs a Go backend and an older PHP admin site. Both need to create workspaces for districts that hold their own buckets, and a developer copying names from one codebase to the other keeps getting the capitalization wrong.

The Admin API fields for a customer-linked Enterprise Frontier Safeguards (EFS) workspace on Claude Platform are spelled per SDK language:

| API field | Java | PHP | C# and Go |
| --- | --- | --- | --- |
| `user_profile_id` | `userProfileId` | `userProfileID` | `UserProfileID` |
| `safeguards_storage` | `safeguardsStorage` | `safeguardsStorage` | `SafeguardsStorage` |
| `transcripts_storage` | `transcriptsStorage` | `transcriptsStorage` | `TranscriptsStorage` |
| `external_key_id` | `externalKeyId` | `externalKeyID` | `ExternalKeyID` |

Go starts each name with a capital and PHP with a lowercase letter, while both end their two ID fields in `ID`. Java alone ends them in `Id`. The first field takes the district's user profile ID, both storage fields take its registered bucket, and the key field is set only when the district's key was registered.